**A stream cut out right after Claude's response included some tool calls, and the SDK thread helper kept them. Should I run them?**

That depends on whether the request enforced a schema. After a dropped stream, the SDK helper for message threads (beta on the Claude API) retains the finished blocks and the text received so far. When that retained part ends in tool calls, the usual step is to answer them in your next message.

The exception is a request that uses a strict tool or a JSON output format. Then leave those calls unexecuted and don't continue the thread. Start a new thread with a create request that omits the partial response and ends with your own last message. If the helper's params (`thread.params` in Python) end with that `assistant` message, delete it from `messages` first.